**Claude Tag pairings: many workspaces, one organization**

A Claude Tag workspace pairing, the link that lets `@Claude` run in Slack, is one-to-many in a single direction. One Claude organization can connect multiple Slack workspaces. Each Slack workspace or Enterprise Grid, however, pairs with just one Claude organization at a time. A company with more than one Claude organization, for example a subsidiary that has its own, should agree on which organization holds the pairing before connecting.